Hiding Claude's reasoning in Claude Code doesn't save money: every thinking token generated is charged, even when collapsed or redacted. To read that reasoning, which starts out collapsed, switch on verbose mode with `Ctrl+O` and it appears in gray italics. In an interactive session on the Anthropic API, the thinking blocks arrive redacted by default, and the setting that makes full summaries available on expansion is `showThinkingSummaries: true`.